# Worked Example: Removing One Memory on Claude Platform on AWS

A developer working on Claude Platform on AWS has a memory store containing one outdated memory, and wants to remove that memory with curl. The tool for this is the beta Delete a Memory endpoint, which removes a single memory with `DELETE /v1/memory_stores/{memory_store_id}/memories/{memory_id}`.

**Building the URL.** On Claude Platform on AWS, the path follows the host `aws-external-anthropic.$AWS_REGION.api.aws`. The developer fills in the two path placeholders from `$MEMORY_STORE_ID` and `$MEMORY_ID`.

**Choosing the Anthropic headers.** The endpoint accepts three optional headers, and this request uses all of them. `anthropic-version` takes a string. `anthropic-beta` is an array of AnthropicBeta values, and here it holds one value. `anthropic-workspace-id` takes a string, supplied from `$ANTHROPIC_AWS_WORKSPACE_ID`.

**Adding AWS authentication.** The `--aws-sigv4` option names the region and `aws-external-anthropic`. The `--user` option passes the access key ID and secret access key, joined by a colon. The session token travels in the `x-amz-security-token` header.

The assembled command is:

```bash
curl https://aws-external-anthropic.$AWS_REGION.api.aws/v1/memory_stores/$MEMORY_STORE_ID/memories/$MEMORY_ID \
    -X DELETE \
    -H 'anthropic-version: 2026-10-21' \
    -H 'anthropic-beta: agent-memory-2026-07-22' \
    --aws-sigv4 "aws:amz:$AWS_REGION:aws-external-anthropic" \
    --user "$AWS_ACCESS_KEY_ID:$AWS_SECRET_ACCESS_KEY" \
    -H "x-amz-security-token: $AWS_SESSION_TOKEN" \
    -H "anthropic-workspace-id: $ANTHROPIC_AWS_WORKSPACE_ID"
```

`$AWS_REGION` appears twice, once in the host name and once in the signing string. In all, the command reads seven shell variables: `AWS_REGION`, `MEMORY_STORE_ID`, `MEMORY_ID`, `AWS_ACCESS_KEY_ID`, `AWS_SECRET_ACCESS_KEY`, `AWS_SESSION_TOKEN` and `ANTHROPIC_AWS_WORKSPACE_ID`.